**Design note: bucket placement, cost and ownership for Enterprise Frontier Safeguards**

*Scope:* Enterprise Frontier Safeguards (EFS), a beta feature, on Claude Platform on AWS.

**Location.** The storage bucket is an Amazon S3 bucket, and it has to be in a supported AWS region. Anthropic's recommended bucket region is `us-east-1`. Settle the cloud account and region before setup starts. Where the AWS organization uses resource control policies (RCPs) to block outside accounts, ask early for an exception for Anthropic's AWS account.

**Cost.** Anthropic charges nothing for EFS. The cloud provider still bills for storage, reads, writes and key operations, along with any applicable network transfer. Anthropic performs its reads and writes against the bucket from its own regions, and that can affect the network transfer costs.

**Lifecycle.** Customer-owned storage can be undone only in part. Changing the bucket is possible, and so is ending its use, but ending it removes the workspace from EFS. Using such storage can turn on Access Transparency, the record of Anthropic personnel access to covered data, permanently. The bucket should be planned for a single Anthropic organization.

**Ownership.** Three groups share the work:

| Role | Responsibility |
| --- | --- |
| Cloud admin | Runs a setup file from the Claude Console that creates the bucket and a key and gives Anthropic access |
| Organization Admin | Connects the bucket, turns on EFS per workspace and attaches any key in the Claude Console |
| Reviewers | Review Safety Cases |